One of Anthropic's service providers also processes a user's search words in cases where search of academy.claude.com ranks results by meaning. Server logs, on the other hand, never record the search text or the user's identity. Both points come from the marketplace listing on claude.com for the tool set they describe, the Claude Academy connector.